Legistry, according to its Claude marketplace listing, handles formation, bookkeeping and taxes for corporations (Kapitalgesellschaften) in Germany. The Legistry connector lets Claude work with the data that a user's GmbH or UG keeps in Legistry. Claude acts with the user's own permissions, and it works only for the companies that this user has access to in Legistry.